An engineering manager notices her team spending days on code that fires many live requests at Claude in parallel, for a job whose results aren't needed until tomorrow. She wants to hear from someone who dropped that approach.

Andy Edmonds, Product Manager at Quora, described doing so with Anthropic's Batches API, which processes groups of queries asynchronously. In Anthropic's October 8, 2024 announcement, he said it "provides cost savings while also reducing the complexity of running a large number of queries that don't need to be processed in real time." He added: "It's very convenient to submit a batch and download the results within 24 hours, instead of having to deal with the complexity of running many parallel live queries to get the same result. This frees up time for our engineers to work on more interesting problems."